Five places may have to be consulted for a single client review, according to Anthropic: the customer relationship management system (CRM), the custodian, portfolio reporting, the financial plan and notes from the last meeting. After that, every follow-up gets logged by hand. Anthropic also claims that preparing for meetings and following up afterward take more of most advisors' week than time with clients does. Both statements appear on its page for the webinar "Inside Claude for Financial Advisors."